**What exactly triggers the setup component under Argo CD?**

*I'm writing an on-call runbook for our Claude Enterprise MCP tunnel stack and want to list when setup executes. Is it tied to the first install, to version changes, or to something else?*

It is tied to the sync. Each time Argo CD performs a full sync of the MCP tunnel stack, the setup component runs; this is the component that stores the stack's certificates in a Secret. Two conditions stop it. One is `setup.skip` set to `true` in your chart values, and the other is using your own server certificate. If neither applies to your install, your runbook should expect a setup run on every full sync, the tenth as much as the first.